Some operational needs belong to one study alone and fit nowhere else in a protocol: handling biospecimens, running imaging core lab procedures, or requiring special equipment or facilities, as in the example "Sites must have capability for 24-hour monitoring for first infusion". Where applicable, a protocol also needs round-the-clock (24/7) study team contacts, a procedure for emergency unblinding, and a plan for intervention-related medical emergencies. Anthropic's clinical-trial-protocol skill, in the life-sciences repository, gathers all of these under Section 10.13, Additional Considerations.